**Q: Got the authorization code. How does my MCP client turn it into a token, and will it always get a refresh token?**

A: In Model Context Protocol (MCP) authorization over HTTP, after validating the redirect's `iss` issuer value, the client sends three things to the `token_endpoint` listed in the authorization server's metadata: the code, the PKCE verifier that goes with the `code_challenge` sent earlier, and the same `resource` value (the MCP server's URL) used in the authorization request.

The client receives an access token, for example:

```json
{
  "access_token": "eyJhbGciOiJSUzI1NiIs...",
  "token_type": "Bearer",
  "expires_in": 3600,
  "scope": "mcp:tools"
}
```

A refresh token isn't guaranteed. The authorization server can choose to return one, and this example response has none.